**Q: New to Claude Code permissions here. I got "File is covered by a Read deny rule in your permission settings and cannot be edited." What should I change?**

That depends on whether you want Claude to modify the file. The error appears because the Edit or Write tool targeted a path that one of your `Read` deny rules matches.

If the change should go through, remove the `Read` deny rule or narrow it so it no longer matches the path. You can do that in `/permissions` or in your settings.

If the file has to stay as it is, leave the rule in place and add an `Edit` deny rule for the same path. `Read` deny rules don't cover the NotebookEdit tool, and the extra `Edit` rule blocks it as well.